Twenty-four tools appear on the Claude marketplace listing of a plugin for searching and analyzing customer feedback, and that plugin is Unwrap. The list of 24 opens with `list_views`, `get_started` and `list_feedback_integrations`, in that order. Further down, the Unwrap list also contains `plot_chart` and `leave_feedback`.